A Mac user who wants to continue their own work in one window while Claude opens apps, clicks and types elsewhere on the same machine is describing a specific option within Claude's computer use, the feature through which Claude operates apps. That option, which Anthropic released as a beta on September 2, 2026, is named Background mode.